`/brief topic [query]` is the topic brief mode of the `/brief` skill in Anthropic's legal plugin, published in the anthropics/knowledge-work-plugins repository. Its workflow has three steps. Claude accepts the user's query, searches connected sources, and synthesizes the findings into a structured brief. The search covers documents (internal memos, prior analyses, playbooks, precedent), email (prior communications on the topic), chat (team discussions) and the CLM, or contract lifecycle management system (related contracts or clauses).